Sync from GitHub can be run again to keep a code-based Claude design system current. Change the code first, then sync; notes and edits made on the design system's page are kept. Updating the design system does not alter work that already exists. Every deck and design holds its own copy of the design system from the time it was made, so you have to ask Claude to update it. Design systems, which store a brand's colors, type and components, are in beta on Pro, Max, Ultra, Team and Enterprise plans.